The founder of a knitting-pattern assistant is hunting for a per-job price. She wants Claude to tidy the assistant's saved customer preferences now and then, and her budget has an empty cell labeled "fee per cleanup".

The cost is counted in tokens. The cleanup is a dream, a research preview feature of Claude Managed Agents, and dreams are billed at standard API token rates for the selected model. The `model` argument therefore decides which rates apply. In this Python SDK call, the tokens are billed at Claude Opus 5.6 rates:

```python
dream = client.beta.dreams.create(
    inputs=[
        {"type": "memory_store", "memory_store_id": store_id},
        {"type": "sessions", "session_ids": [session_a, session_b]},
    ],
    model="claude-opus-5-6",
)
```

Choosing another supported model, such as `claude-haiku-5-5`, switches billing to that model's rates. The `usage` field on the dream reports the exact totals.